Changes to a Sign in with Claude app (beta), such as a new name, logo, or homepage, normally send a live app back to review. Two special cases alter that. If Anthropic invoices your organization, changes need no review at all. If the app is limited to members of your Claude Console organization, a change can still be reviewed, but members are able to sign in for as long as that review runs.